# Troubleshooting: Claude Code starts without fast mode although `fastMode` is `true`

**Symptom.** Your `~/.claude/settings.json` contains `"fastMode": true`, yet a new Claude Code session opens with fast mode (more speed at a higher cost per token) switched off. Check these causes.

**The session has `CLAUDE_CODE_DISABLE_FAST_MODE` set.** This environment variable disables fast mode for that session, and the `fastMode` key has no power to override it.

**You are on Google Cloud.** With Google Cloud's Agent Platform or Claude Models on Google Cloud (Anthropic managed), a stored `true` is ignored. The `/fast` command, which elsewhere saves the key to `~/.claude/settings.json` and removes it when you toggle fast mode off, doesn't save it on these platforms.

**The model is Fable 5.2.** New Fable 5.2 sessions honor the saved value only if you also ran `/fast` while Fable 5.2 was the model in use.

**A settings file sets `fastModePerSessionOptIn` to `true`.** This Boolean defaults to `false` and can sit in any settings file. Once it is `true`, the saved preference stops applying at startup, and you run `/fast` in every session where you want fast mode. Passing `fastMode: true` through the `--settings` flag still works for that session, except when the opt-in key comes from managed settings.

**Related symptom: `/fast on` is refused.** If the message says your organization has disabled fast mode, check whether managed settings define `fastModePerSessionOptIn`; Team and Enterprise plan Owners can roll it out through server-managed settings. In that case `/fast on` is rejected anywhere other than an interactive terminal session: in non-interactive mode, in the VS Code extension and in cloud sessions.